Dewi manages a furniture showroom in Jakarta and needs prices collected from several supplier websites. None of those sites links up with Claude, and she can't keep her phone open for an hour while customers are waiting.

Claude Duet handles both problems. It works on its own computer in the cloud, so a job can continue after she closes the app. For websites without a connector, which is a link between Claude and an app, Claude Duet uses its own browser in the cloud. Dewi describes the job in a typed or voice message and puts the phone away.

One limit applies during the research preview: you can't watch Claude Duet work in its browser or take over that browser. Using it requires an invitation, a Pro, Max, or Ultra plan, and an account in the US, India, Indonesia, Brazil, or Japan.